Formative Check, a section of the social studies teacher plan in Anthropic's `k12-lesson-differentiation` skill, has two required elements, and the first is a mid-lesson checkpoint. It must be a specific check during sourcing or analysis work that names its trigger or artifact; "Circulate and observe" does not pass. In the skill's example, the teacher collects and scans the completed sourcing organizers, and if fewer than half of students identified the author's purpose, pauses to model the HAPP frame with a think-aloud before the claim paragraph.